**Three files, three destinations**

Consider a Claude API agent that loads three files. The user wrote the first, a style guide, and expects Claude to follow it, so a user message can carry it. Outside contributors can edit the second, and the user wouldn't expect Claude to trust it, which restricts it to a `tool_result` block. The third holds instructions that nobody except the operator controls. That one can go in a `role: "system"` message on a Claude model that accepts system messages, loaded a single time, with every later revision appended as it appears.